**Test session worked. Can I close the incident?**

*Our restored self-hosted Claude Managed Agents deployment ran a command in a fresh session, and clients are back on. Feels finished to me. Anything I'm forgetting?*

Up to three tasks remain:

1. **Idle cleanup:** turning it off was part of preparing for the restore, so check when it's safe to turn it back on.
2. **Scheduled deployments:** if you paused any, ask their creators to unpause the ones that they still want.
3. **Files API:** if the restored deployment uses it, list the files whose contents are gone by running `cma-server files audit`. Follow the documentation in the new archive for how to run it.

The `_upgraded` database, which holds what clients wrote between the backup and the restore, can stay until you're sure that those records aren't needed.